Only the Git-reviewed build of a wind farm operator's turbine-maintenance plugin should reach technicians, even though administrators sometimes save edits in claude.ai. For an organization-owned Claude Enterprise plugin, what matters is where the pin (the permanent choice of which version members are served) was last set. If it was last set through the Plugins API, a version that an administrator saves in claude.ai is stored and not served until someone chooses it, whatever the newest version was before the save.

The developer cannot look this up, because no field shows where the pin was last set. A pin set through the API before November 8, 2026, should also be treated as set in claude.ai. Her pipeline therefore sends `POST /v1/organizations/plugins/{plugin_id}` with the wanted version on every run, even when that version is already served. Each successful request sets the pin through the API again.